**Questions and answers: who does what in Anthropic's Google Ads copy workflow**

These answers concern the Claude Code workflow that Anthropic growth marketer Austin Lau built for Google responsive search ads (RSAs), as Anthropic described it in January 2026.

*What does Claude Code handle?*
After Austin types /rsa, a custom slash command he created, Claude Code asks him for keywords, existing copy and campaign data. It cross-references those inputs against Agent Skills he created on three subjects: Google Ads RSA best practices, product accuracy, and Anthropic's brand tone and voice.

*What informs the messaging?*
The workflow uses existing campaign and ad performance data to help indicate what kinds of messaging resonate with prospects.

*Is the first draft final?*
No. Austin called Claude a great brainstorming partner that sometimes misses on the first try, and said, "A lot of the work I do is riffing and going back and forth to help refine the copy over time." He judges headlines on value proposition, tone and distinctness from competitors.

*Who wrote the examples that Claude is given?*
Austin said all the copy and examples were written in partnership with the product marketing and copywriting teams.

*What did the workflow save?*
Anthropic's article reported hours per week on copy creation and character validation, time that let Austin run more copy experiments and iterate faster.

*Why could a non-coder build it?*
The article argues that non-technical employees are already experts in their own domains, knowing their workflows, friction points and required outputs, and that Claude Code enables them to fix recurring technical problems themselves. It recommends four practices: starting with small, repetitive steps, letting curiosity drive the work, talking to Claude like a colleague hearing a problem, and building on existing resources.